**`(typeof X)[number]` and related style rules**

`(typeof X)[number]` is the pattern that the style notes in the CLAUDE.md of anthropic-sdk-typescript give for deriving a type from a single constant `X`, so that the list and the type can't drift apart:

```ts
(typeof X)[number]
```

The same notes say a state with several cases is modeled as one discriminated union, not as parallel maps. On naming, options that stay in JavaScript are camelCase, while anything sent to the API as-is keeps its snake_case wire name.